**Q: I'm hacking on a prototype with Claude on Amazon Bedrock and the fields I need change almost daily. Is the generic `to_json` trick a good fit, and what else is it for?**

Your project matches it well. The flexible schema approach uses one `to_json` tool that accepts any object, and you describe the wanted structure in the prompt. The Claude Academy course "Claude with Amazon Bedrock" recommends it for three situations:

- rapid prototyping and experimentation
- simple data extraction tasks
- work where the data requirements change frequently

You are in the first and third cases, and each change costs you only a prompt edit. The output is not quite as good as a dedicated schema's, so switch to a dedicated schema if the prototype becomes a critical production extraction task.